**Q: How does MagicSchool vet a model before students use it, and why did it pick Claude?**

Chris Rohlfs, Staff Data Scientist for AI Trust, Safety, and Quality at the K-12 AI platform MagicSchool, said the company puts every model through extensive red-teaming before it goes into the platform. Red-teaming means deliberately probing a model to find unsafe or unwanted behavior. Asked by Anthropic why MagicSchool chose Claude Haiku 4.5 as its moderation judge, Rohlfs said that for student-facing tools, "where the stakes are highest, Claude has consistently been the strongest choice." He singled out high performance against MagicSchool's own safety benchmarks as the most notable reason. This is MagicSchool's assessment, drawn from its own testing.